An interactive-fiction publisher on the Build tier keeps older stories on Claude Fable 5 and Claude Fable 5.1 and writes new ones with Claude Fable 5.2. Its scheduler treats all of them, plus a Claude Mythos 5.2 experiment, as one bucket.

The Claude API groups them differently. Claude Fable 5.2 has its own limits, while Claude Fable 5.1 and Claude Fable 5 share a second set with the same numbers. On Build, each set allows 10,000 requests per minute (RPM), 1,500,000 input tokens per minute (ITPM) and 300,000 output tokens per minute (OTPM). Start allows 4,000 RPM, 500,000 ITPM and 100,000 OTPM; Scale allows 13,000 RPM, 4,000,000 ITPM and 800,000 OTPM.

Claude Mythos 5.2, Claude Mythos 5.1 and Claude Mythos 5 fall outside those figures and share their own set, so the scheduler needs three buckets.